# Pull request description: enable dynamic workflows in our Java service

**Summary.** This change lets our Claude Managed Agents agent write workflows, which are programs that run many agents, and start runs of them. The feature is in beta under the header `managed-agents-2026-04-01`.

**Configuration**

- The on/off switch is the `workflows` setting inside the agent's `multiagent` block.
- Our two reviewer agents are listed as predefined agents. The Java SDK calls that list `predefinedAgents`, as PHP does. The base name is `predefined_agents`, and C# and Go use `PredefinedAgents` under `Workflows` and `Multiagent`.
- A run may also use inline agents, which the workflow program defines itself. Inline or predefined, each agent gets its own session thread and a prompt that the program wrote.

**Model.** We use `claude-fable-5-2`. Workflow runs also support `claude-fable-5-1` and `claude-fable-5`, the Mythos models `claude-mythos-5-2`, `claude-mythos-5-1`, `claude-mythos-5` and `claude-mythos-preview`, and several Opus, Sonnet and Haiku models.

**Behavior for reviewers to note.** The platform has no approval step ahead of a run. The agent writes the workflow and starts it in one turn. We want to see plans first, so the agent now receives this instruction:

```text
Before starting a workflow run, describe it and wait for my approval.
Split the review by supplier. Report every agent that failed.
```

The second line of the instruction guides how the run does its work. A developer can steer both how the work is split and what happens when an agent fails.

**Stopping a run.** If a run starts that we did not approve, we ask the agent to stop it, which is how any run is stopped.